Claude can use a skill automatically, and an owner distributing skills to a Team or Enterprise organization has a way to help it judge when a skill applies. Claude draws on a piece of text attached to each skill when making that determination, so the text needs to be clear and to match the skill's real function. If a skill formats meeting notes, for example, the text should say exactly that rather than something broader. That text is the skill's description.